**What's the endpoint for forcing a Claude Enterprise user to sign out, and does it need a special header?**

Send a POST request to the member's `sign_out` path in the Admin API, with the member's ID in place of `{user_id}`:

```
POST /v1/organizations/users/{user_id}/sign_out
```

A special header is required. Anthropic's Claude changelog of Nov 5, 2026 lists the endpoint as beta and says it needs the `admin-user-sign-out-2026-10-08` header. One such call signs that member of your Claude Enterprise organization out of Claude, ending their sign-in sessions and trusted devices while keeping them in the organization.